**Q: Who actually holds the cost controls for Claude at a company, IT or the developers?**

That depends on how Claude is run, according to Anthropic's August 2026 guide to cost visibility and control in Claude. When Claude runs as a product for your employees, the controls sit with the admin; in Claude Enterprise these include access gating, model controls and hard spend caps. When Claude runs as an API behind your applications, the controls sit with the engineers who build on it, using levers on the Claude Platform such as prompt caching and batch processing. Anthropic says most large customers use both, so a big organization will often have admins and engineers each managing part of the spend.